Three tasks depend on comprehensive logs and audit trails, according to Anthropic's Zero Trust guide for AI agents: checking that access controls did their job, investigating an incident, and demonstrating compliance. Access controls cannot serve these tasks alone, since their role is to stop unauthorized actions and not to show what took place. The capability that fills the gap is observability, which the guide counts as effective when it records the agent's action, the reason for it and the party who authorized it.